**When the supplier-quote-request skill recommends a bid, that recommendation gets saved as the selection, doesn't it?**

No. In the claude-for-manufacturing plugin, the supplier-bid contract keeps the two apart: "A recommendation is never a selection record." The selection record is the record of which bid was chosen in a sourcing event. One is written per sourcing event, and only when the buyer tells the `supplier-quote-request` skill which bid they chose. The contract puts the division of labor in one line: "The buyer decides; the skill records it." Until the buyer states a choice, the skill's own preference among the bids does not produce a selection record.